**How do I turn a Claude Code plugin on or off in a settings file?**

*New here. I want to switch one plugin on and another off by editing JSON. What's the key, and how do I name the plugins?*

Use `enabledPlugins`. It's an object whose keys have the form `plugin-name@marketplace-name` and whose values are Booleans. This example turns on `code-formatter` from the `team-tools` marketplace and turns off `experimental-features` from `personal`:

```json
{
  "enabledPlugins": {
    "code-formatter@team-tools": true,
    "experimental-features@personal": false
  }
}
```

The key is unset by default. Claude Code accepts it in any settings file: user (`~/.claude/settings.json`), project (`.claude/settings.json`), local (`.claude/settings.local.json`), or the managed settings your organization deploys.